**Commitment tracking in your own Claude Tag channel**

Claude Tag is Claude working inside Slack. Your own channel, a Slack channel with only you and Claude in it, can act as a record of work you have committed to and might forget. Commitments get into it in one of two ways. After agreeing to do something in a different channel, you either forward that message to your own channel or write a short note there describing what you promised. Claude can then track those items from what the channel contains.